A Claude API response may contain several `tool_use` blocks in a single turn, each marked `"toolset_name": "browser"`. To know which action a block requests, read its `name`: a value like `left_click`, `type`, `screenshot`, `navigate` or `read_page`. Its `input` holds the parameters of that one action and nothing else. An abbreviated example, without the other fields:

```json
{"type": "tool_use", "name": "left_click", "toolset_name": "browser"}
```

Such blocks are calls to member tools of the browser use tool's toolset, `browser_toolset_20260801`.